**I'm new to Anthropic's playground plugin. Say I want an interactive tool for building a regex one day and for choosing typography the next. Which of the skill's templates cover those, and is there one for learning a subject too?**

The playground skill in Anthropic's claude-plugins-official repository has a template for each. Regex belongs to `data-explorer.md`, which handles data and query building, including SQL, APIs, pipelines and regex. Typography falls under `design-playground.md`, the template for visual design decisions such as components, layouts, spacing, color and typography. For learning there is `concept-map.md`, aimed at learning and exploration through concept maps, knowledge gaps and scope mapping. Claude loads the matching file from the skill's `templates/` folder and uses it to build the interactive HTML playground.